**Questions and answers: detection, bundling and tracing in Claude Code**

*How can a script tell that it is running inside something Claude Code started?*

Read the `CLAUDECODE` environment variable. Claude Code gives it the value `1` in the subprocesses it spawns: the Bash and PowerShell tools, tmux sessions, hook commands, status line commands, and stdio MCP server subprocesses.

```bash
echo $CLAUDECODE
```

*Why does it print `1` in my IDE's terminal?*

IDE extensions also set `CLAUDECODE` in their integrated terminals.

*Can `CLAUDECODE` separate a hook from an MCP server?*

No, because it is set in both. To find out whether the current process was spawned directly by a tool call or hook, rather than inside a stdio MCP server that Claude Code started, check `CLAUDE_CODE_CHILD_SESSION`.

*How do I make `claude --cloud` upload the repository on my machine?*

Set `CCR_FORCE_BUNDLE` to `1`, which forces `claude --cloud` to bundle your local repository and upload it. This requires feature-flag fetching, which some environment variables turn off.

*Where do logs and traces go with detailed beta tracing?*

With `ENABLE_BETA_TRACING_DETAILED=1`, they go to the OTLP/HTTP endpoint named in `BETA_TRACING_ENDPOINT`. That endpoint receives them in place of the configured exporters.

*Can a repository set that tracing endpoint for everyone who clones it?*

It can't. `BETA_TRACING_ENDPOINT` is ignored in project and local settings. Set it in your shell, in user settings, or in managed settings.